**Installing, checking, formatting and testing the Claude Code base action**

A developer working on the base action in anthropics/claude-code-action, the GitHub Action that runs Claude Code within workflows, has a Bun command for each routine task. Dependencies are installed with `bun install`. For the build and type check, the command is `bun run typecheck`. Formatting the code takes `bun run format`, and verifying that formatting takes `bun run format:check`. The tests run with:

```bash
bun test
```